**What `enforceConsoleSignInOrgList` changes for users**

With `enforceConsoleSignInOrgList` set to `true` and allowed organization IDs in `forceLoginOrgUUID`, Claude Desktop 5.11492.0 or later behaves differently in three ways. A user who picks an unlisted Claude Console organization gets a message that begins "This computer only allows certain Claude Console organizations." A saved sign-in from an unlisted organization can't start sessions in the Claude tab or the Code tab. At every launch the app renews each saved sign-in with Anthropic, and a failed renewal means that no session starts.